Priya runs a small team that builds on the Claude API, and her colleagues have started several dreams over the past week. She has been keeping a spreadsheet of their IDs by hand so she can see what exists, but entries keep going missing when someone forgets to add a row.

The spreadsheet is unnecessary. The Claude API has a beta endpoint, List Dreams, at `GET /v1/dreams`, which returns the dreams in the workspace. Results arrive newest first, so the most recently created dream sits at the top of the response.

```bash
curl https://api.anthropic.com/v1/dreams \
    -H 'anthropic-version: 2026-10-21' \
    -H 'anthropic-beta: dreaming-2026-04-21' \
    -H "Authorization: Bearer $ANTHROPIC_API_KEY"
```

Archived dreams are omitted from this listing unless Priya adds `include_archived=true`.